A first-time principal investigator fears she has forgotten some category of check on her participants' well-being. The clinical trial protocol template in the anthropics/healthcare clinical-trial-protocol skill gives her a list to compare against. Section 8.2, Safety and Other Assessments, names ten kinds of procedures that a protocol may list and describe, as applicable:

1. Physical examination
2. Vital signs
3. Electrocardiograms (EKGs)
4. Radiographic or other imaging assessments
5. Biological specimen collection and laboratory evaluations
6. Special assays or procedures
7. Counseling procedures, including dietary or activity considerations
8. Assessment of study intervention adherence
9. Questionnaires or other instruments for patient-reported outcomes, such as a daily diary
10. Assessment of adverse events

Because the list applies only "as applicable," she describes the ones her trial uses. Reading it, she notices that she had left out the dietary counseling participants must follow during the study.